While learning how AWS request signing works, a student opens a directory under `test/fixtures/aws-sigv4-suite` in the anthropics/sandbox-runtime repository. She sees files sharing one name with different extensions and cannot tell input from output.

Each directory is one test vector, a worked example for AWS Signature Version 4 (SigV4), and it holds five files:

- `<name>.req` is the raw HTTP request to sign.
- `<name>.creq` is the expected canonical request.
- `<name>.sts` is the expected string to sign.
- `<name>.authz` is the expected Authorization header.
- `<name>.sreq` is the expected signed request.

She should start with `.req`, since it is the request being signed and the other four files are expected results. One of those four is present but unused: the Anthropic Sandbox Runtime tests do not consume the `.sreq` file.